**Q: How do I control whether a Messages API call goes through priority capacity? I tried guessing `"priority"` as a value.**

The parameter you want is `service_tier`, but `"priority"` isn't one of its values. The Claude Messages API accepts exactly two: `"auto"` and `"standard_only"`. Anthropic offers different levels of service for API requests, and this optional field decides whether a given request runs on priority capacity, when that is available, or on standard capacity. It goes in the request body:

```json
{
  "service_tier": "standard_only"
}
```

Priority capacity is only used if it's available, so no value of `service_tier` is a promise that a request will get it.